**Q: So I'm sending Claude three different reports in one API request, and I'd love to label each reference with the report it came from. How can I tell them apart?**

Two fields in each Claude API citation cover this. A citation is the structured reference Claude returns for a claim when you enable the citations feature on your document blocks.

The first field, `document_index`, tells you which document Claude is referencing, and it is useful precisely when you provide multiple documents. The second, `document_title`, is the title you assigned to that document through the `title` field of its document block. If you gave a block `"title": "earth.pdf"`, citations that point to it carry that name in `document_title`, which makes a readable label for each of your three reports.